**What is Aptus.AI - NextOS? I saw it in the Claude marketplace.**

Aptus.AI - NextOS is a plugin listed in the Claude marketplace that brings the Aptus.AI legal platform into an AI assistant. What it currently gives the assistant is NextOS's legal research capability. In practice, you can ask your assistant what a law, regulation or court ruling provides on a particular point, and the plugin returns a report with quotations and links to the full text on Aptus.AI. The listing says that legal research is what the plugin offers "today", so that describes its present scope.